Mateo keeps four Claude Code sessions open side by side: one on a feature, one on tests, one on a bug and one on documentation. They all look identical, and twice today he has typed an instruction into the wrong window. His workaround is a sticky note on the monitor that maps window positions to tasks.

The `/color` command, which is built into Claude Code, does this job better. It changes the prompt input color, which is useful for telling sessions apart at a glance when 3–5 of them are open. Mateo runs it in each session and gives every one a different color:

```
/color
```

The habit pairs with the Claude Code team's practice of running 3–5 sessions in parallel, each in its own git worktree.